**Q: I'm hardcoding an allowlist of `ES256` and `HS256` for Claude Managed Agents grants. Anything wrong with that?**

Remove `HS256`. A workload authorization grant (beta, by request) must never be accepted with an HMAC algorithm or with `none`. The grant is a JWT whose header looks like this:

```json
{
  "alg": "ES256",
  "typ": "oauth-wag+jwt",
  "kid": "key-..."
}
```

Take the issuer's key that `kid` identifies and verify the signature with it. The rule for the algorithm is that the grant's `alg` must equal that key's `alg`. The value is currently `ES256`, so compare the header against the key's own `alg` and reject any mismatch.